**Q: Is the Video Creation Skills plugin for Claude only for product demos? I need a tutorial and a short vertical clip.**

No, product demos are one of five video types that the Video Creation Skills plugin lists on the Claude plugin marketplace. The full set is concept explainers, product demos, tutorials, launch clips and 9:16 reels. Both of your needs are on that list: tutorials are named directly, and 9:16 is the tall, vertical aspect ratio, so a short vertical clip matches the reel format. The listing describes the videos that Claude makes with the plugin as branded and narrated, with word-synced captions.